**Q: I'm on Claude Pro and want to make a deck public, but the chat behind it is full of messy brainstorming. Does that get published too? And what could my friend on Free do?**

Your chat stays private. On Pro and Max plans, you can keep an artifact (a standalone output you made with Claude) to yourself or share it with anyone who has the link. You can also publish a design or a deck as a public artifact, and only the artifact becomes public.

On the Free plan, your friend can copy their work, download it, or publish it so anyone with the link can view it. Anyone an artifact is shared with needs a Claude account to open it.